The read-only `id` attribute of the Anthropic Terraform provider's `anthropic_beta_external_storage` resource holds the External Storage ID, which starts with `estrg_`. One case differs. Through Claude Platform on AWS, storage whose `provider_config.type` is `aws` has its bucket ARN as its ID instead:

```
arn:<partition>:s3:::<bucket_name>
```

Here `<partition>` is the partition of the bucket's region.